**First step for a noisy channel**

When Claude is chiming in too often without being tagged, adjust its instructions with more specific guidance before anything else. For example, this message keeps Claude answering about decisions and current work and has it leave scheduling alone:

```
@Claude answer questions about our decisions and the work we're doing. Skip scheduling.
```

The adjustment takes effect by way of the channel's notes, which is how Claude Tag refines the scope of its untagged replies.